**Am I right that the Carbone Skill isn't limited to Word files, and that Claude could use it for spreadsheets and slides too?**

That's right. The marketplace listing for the Carbone Skill, the official Claude plugin for the Carbone templating language, says it works across all supported output formats and names eight: DOCX, XLSX, PPTX, ODT, ODS, HTML, Markdown and PDF. Spreadsheets are represented by XLSX and ODS, and slides by PPTX. With the skill installed, the listing says, Claude can do two kinds of work in these formats: design a Carbone template from scratch, or embed correct Carbone tags into documents that it generates.